**I have a skill called `deploy` on my claude.ai account, and it's synced to Claude Code. What do I type to run it?**

Type `/deploy`. A skill synced from claude.ai takes its Claude Code command name from the skill's name on your claude.ai account. This differs from a local personal or project skill, whose command comes from its frontmatter `name` or its directory name.

One condition applies: the account skill `deploy` is `/deploy` while no other command uses that name. If a project skill or a file such as `.claude/commands/deploy.md` already provides `/deploy`, don't count on that command reaching the synced skill.